**How Claude describes a region to magnify**

To ask for a closer look, Claude names a rectangle with four integer pixel values measured from the image's top-left corner, where x grows rightward and y grows downward. The left and top edges are `x1` and `y1`. The right edge `x2` has to be greater than `x1`, and the bottom edge `y2` greater than `y1`. All four are mandatory. A valid input for the upper band of a 1325x777 chart is:

```python
{"x1": 0, "y1": 0, "x2": 1325, "y2": 233}
```

The Claude Cookbook's Python recipe declares this `input_schema` in `ZOOM_TOOL`, a `ToolParam` whose name is `"zoom"`.